**Picking up new skills without restarting a Claude Code session**

When a `SessionStart` hook installs skills, Claude Code can make them usable in that very session if the hook returns `reloadSkills: true`, which triggers a re-scan of skill directories. Release 2.1.152 introduced this, along with letting those hooks name the session on startup and resume through `hookSpecificOutput.sessionTitle`. For a user who wants to re-scan by hand with no restart, that release added the command `/reload-skills`.